**Q: Reviewing a teammate's TypeScript handler for Claude Managed Agents. Why is there an `evaluated_permission` check when we already match the event type and tool name?**

```ts
if (event.type === 'agent.custom_tool_use' && event.name === 'linear_graphql' && event.evaluated_permission === 'allow') {
  const result = await linear.request(event.input.query, event.input.vars)
}
```

Keep it. The type and name tell you which custom tool the agent wants, but not whether the call is allowed. An `agent.custom_tool_use` event can be evaluated as `allow`, `ask` or `deny`, and the branch in which your orchestrator (the process reading the SSE stream) runs the call directly is for `allow` only. Events evaluated as `ask` or `deny` need separate handling. Without the check, those calls would also run with your host's credentials.